**Oral exam: reading an unfamiliar MCP tunnel compose file**

*Examiner:* Here is a `docker-compose.yaml` for an MCP tunnel on Claude Platform, which is in research preview. It lists `cloudflared`, `mcp-proxy` and `hello-mcp`. Which install path produced it?

*Candidate:* No `setup` service is present, so it matches the path without programmatic access. People use that path when **Set up programmatic access** wasn't turned on, or for local development and testing.

*Examiner:* Does `hello-mcp` tell you anything about the path?

*Candidate:* No. It is the optional Python sample MCP server, and either path can append it:

```bash
cat >> docker-compose.yaml <<'EOF'

  hello-mcp:
    image: python:3.13-slim
    working_dir: /app
    volumes:
      - ./hello_server.py:/app/hello_server.py:ro
    command: sh -c "pip install --quiet mcp && python hello_server.py"
    restart: unless-stopped
EOF
```

The proxy reaches it through the route `echo: http://hello-mcp:9000`, which you can replace or add to.

*Examiner:* Is it locked down like the other two?

*Candidate:* It isn't. `cloudflared` and `mcp-proxy` use images pinned by digest and both set `user: "65532:65532"`, `read_only: true`, `no-new-privileges:true`, `cap_drop` of `ALL`, `restart: unless-stopped`, `stop_grace_period: 30s`, and log limits of `max-size: "10m"` and `max-file: "3"`. The sample shares only the restart policy and uses an image tag.

*Examiner:* Which service receives the tunnel token?

*Candidate:* Only `cloudflared`, through the `TUNNEL_TOKEN` environment variable. On this manual host I would run `export TUNNEL_TOKEN='eyJ...'` with the value copied from the Claude Console before `docker compose up -d`. A programmatic host would run `export TUNNEL_TOKEN=$(sudo cat data/tunnel-token)`.